Any JWT that your identity provider issues can serve as your app's client assertion in the Claude Platform OAuth beta, so long as it matches what the app is configured to require. If the back end's subject is `workload:prod:claude-integration-backend` but the configuration also matches other subjects, `auth.claude.com` accepts matching JWTs for those too. The controls for narrowing this are the subject pattern and the claim conditions, both part of the app's client authentication settings.